Where a company record originates decides which object type it has in Common Room. A record that lives in the workspace, complete with a full profile and a history of signals, is an `Organization`. A net-new company pulled from Common Room's external data graph is a `ProspectorCompany`. Both definitions appear in the Prospector usage guide of the partner-built Common Room plugin, which is kept in the GitHub repository anthropics/knowledge-work-plugins.